A school's parent committee makes its choices in long message threads, and Elena, the secretary, has summaries scattered across five documents. She wants one file that grows with each new decision.

Claude Cowork handles this through a working folder, a folder that Claude is given access to for the task. Elena keeps a folder named Decisions/ and gives Claude access to it in the Claude desktop app. Inside it sits the running decision log, a single file such as decision-log.md. When she asks Claude to record the outcome of a thread, Claude adds the new entry to that log. The decision about the spring fair then lands in the same file as last month's decision about the budget, and Elena has one place to look.